**Q: A colleague mentioned something called Granted that you can add to Claude. I'm new to all this. What is it for?**

Granted is a plugin for discovering grants. It is listed in the Claude marketplace at claude.com/marketplace/plugins/granted, and the listing page has an "Add to Claude" link for adding it. The tagline on that page reads "Discover every grant opportunity in existence." The listing describes three kinds of work behind that line: searching for grant opportunities in natural language, researching US foundations, and analyzing federal award records to see who wins. The tagline is the listing's own statement of the plugin's scope, and the longer description qualifies it slightly by saying "virtually every grant opportunity in existence."